Intermediaries, meaning network components that sit between a client and a Model Context Protocol (MCP) server, have a lighter duty than servers when header validation fails in Streamable HTTP revision 2026-07-28. An intermediary MUST return an appropriate HTTP error status, such as `400 Bad Request`. It is not required to return a JSON-RPC error response. The MCP server itself, when it rejects a request for the same reason, MUST send both the `400` status and the JSON-RPC error `-32020` (`HeaderMismatch`).